For an inventory of Zoom Phone hardware and provisioning, the relevant APIs include List devices, Get device details, List Smartphones, List provision templates, List firmware update rules, List updatable firmwares, List activation codes, List common areas, Get common area settings, List Zoom Rooms under Zoom Phone license and List Zoom Rooms without Zoom Phone assignment. The Classic OAuth Scopes reference of the partner-built Zoom plugin, in the anthropics/knowledge-work-plugins repository, groups them under the OAuth scope `phone:read:admin`.